A designer laying out a long stock report proposes collecting all the graphics into a gallery at the end, which would make pagination easier. The report template of the initiating-coverage skill, found in the equity-research plugin of Anthropic's anthropics/financial-services repository, rules that out. It sets a target of 20-30+ charts throughout the report and states a critical principle: "Charts should be embedded within text sections, NOT grouped on separate pages. Every page (except TOC) should have at least one chart or table."

TOC is the table of contents, the only page exempt from the rule. This fits the template's call for maximum density, with text, charts and tables interspersed and no single chart alone on its own page. In practice the charts are generated as image files with Python (matplotlib or plotly) first, then inserted into the Word document using the DOCX skill.